**A baseline prompt with the whole manual inline**

Before any cost lever is applied, the example claims-adjuster agent in the Claude Cookbook's "Cost Optimization on the Claude API" guide carries its complete underwriting manual, about 12K tokens, inside the system prompt. The order is role first, then instructions, then the document. A start line and an end line mark where the manual text sits: `=== UNDERWRITING MANUAL ===` above it and `=== END MANUAL ===` below it. The layout of this unoptimized prompt is:

```
<role and instructions>

=== UNDERWRITING MANUAL ===
<full policy manual>
=== END MANUAL ===
```